# The Pledge and Standards of the claude-code-action Community

Claude Code Action is a general-purpose Claude Code action for GitHub pull requests and issues, kept in Anthropic's repository anthropics/claude-code-action. The repository's CODE_OF_CONDUCT.md file sets rules of behavior for the project's community. The text is adapted from version 2.0 of the Contributor Covenant, and its Community Impact Guidelines, the part that sets consequences for violations, were inspired by Mozilla's code of conduct enforcement ladder.

The document opens with a pledge by members, contributors and leaders to make participation "a harassment-free experience for everyone." That promise holds regardless of age, body size, visible or invisible disability, ethnicity, sex characteristics, gender identity and expression, level of experience, education, socio-economic status, nationality, personal appearance, race, religion, or sexual identity and orientation. A second pledge commits them to act and interact in ways that contribute to an open, welcoming, diverse, inclusive and healthy community.

Two lists of examples follow. On the positive side are empathy and kindness toward other people; respect for differing opinions, viewpoints and experiences; giving constructive feedback and accepting it gracefully; taking responsibility for mistakes, apologizing to those affected and learning from the experience; and focusing on what is best for the overall community, not just for individuals.

The unacceptable list names sexualized language or imagery and sexual attention or advances of any kind; trolling, insulting or derogatory comments, and personal or political attacks; harassment, whether public or private; and publishing others' private information, such as a physical or email address, without their explicit permission. Its final item covers other conduct that could reasonably be considered inappropriate in a professional setting.